**Why Claude asks about one connector tool but not another**

Two tools from newly added connectors can behave differently in Claude: one triggers an approval question and the other runs without it. The starting value is **Needs approval**, but a connector may arrive with a tool already allowed. Setting a tool to **Always allow** makes Claude skip the question, with an exception on Team and Enterprise plans for tools that can make changes, where Claude may keep asking unless an admin allows it. **Blocked** is another available value. Each of these is a per-tool setting, found in the connector's tool permissions.